An engineering consultancy already puts sensitivity labels on its documents. A developer wants uploads to claude.ai judged against those labels before the file is saved.

Inference hooks for Claude Enterprise include file checks, which are in beta and cover only some uploads on claude.ai. With **Check files** on, the `file` event fires for a file that a file check covers, before the file is stored. The organization's AI security server, the HTTPS service that returns allow or deny verdicts, then decides. An upload that the check refuses isn't stored.

What the server receives is a file frame holding the file's metadata and sensitivity labels, which suits a label rule. If the developer later wants to scan the document itself, an Owner has to turn on **Send file content**. Only then does the frame hold the whole file.